Before a figure that someone else has already calculated goes into a pitch-deck template, it should be checked for accuracy. Anthropic's financial-services repository on GitHub (anthropics/financial-services) supplies a guide for that step: formulas and guidelines for confirming values that arrive pre-calculated in source data. The premise is that the numbers already exist and need verifying. The guide is the "Calculation Verification Reference", stored as `calculation-standards.md` among the reference files of the Pitch Agent plugin's pitch-deck skill.